**Q: Need an allowlist of Claude 5-generation models that can use thinking, grouped by family if possible. And does the Mythos preview count?**

Thirteen Claude 5.x models support thinking, the feature in which Claude reasons through a problem before it answers:

- **Fable:** `claude-fable-5-2`, `claude-fable-5-1`, `claude-fable-5`
- **Mythos:** `claude-mythos-5-2`, `claude-mythos-5-1`, `claude-mythos-5`
- **Opus:** `claude-opus-5-6`, `claude-opus-5-5`, `claude-opus-5`
- **Sonnet:** `claude-sonnet-5-6`, `claude-sonnet-5-5`, `claude-sonnet-5`
- **Haiku:** `claude-haiku-5-5`

The preview counts too: `claude-mythos-preview` supports thinking, so add it as a fourteenth entry. Fable, Mythos, Opus, and Sonnet each contribute three numbered versions, while Haiku has a single 5.x model on the list.